The **Enterprise Frontier Safeguards** card is the route back to Enterprise Frontier Safeguards (EFS, in beta) for customers of Claude Models on Google Cloud (Anthropic managed) who moved a workspace to **Legacy ZDR** (Legacy Zero Data Retention). Choosing **Legacy ZDR** on the workspace's Data retention page in the Claude Console takes that workspace off EFS. To use EFS again afterward on this platform, create a new workspace on the **Enterprise Frontier Safeguards** card.